**Taking a tool away from Claude between turns**

Revoking `get_weather` in the middle of a Claude API conversation, with the cached prefix left intact, takes one `system` message. It has two valid positions, which are the end of `messages` or directly ahead of an assistant message. The Python form is:

```python
{"role": "system", "content": [{"type": "tool_removal", "tool": {"type": "tool_reference", "name": "get_weather"}}]}
```

Send either beta header, `mid-conversation-tool-changes-2026-07-01` or `inline-tools-2026-09-15`, to a supported model like Claude Haiku 5.5; Claude Sonnet 5 is excluded. The block doing the work is `tool_removal`.